**What external ID do the EFS bucket roles expect?**

That depends on whether the stack has a `UserProfileId`. The Enterprise Frontier Safeguards (EFS) CloudFormation template chooses the `sts:ExternalId` with a condition:

```yaml
sts:ExternalId: {"Fn::If": [HasUserProfileId, {"Fn::Sub": "anthropic-efs:${OrganizationId}:${UserProfileId}"}, {"Fn::Sub": "anthropic-efs:${OrganizationId}"}]}
```

`HasUserProfileId` is true when the `UserProfileId` parameter isn't empty. In that case the required value is `anthropic-efs:${OrganizationId}:${UserProfileId}`. Otherwise it is `anthropic-efs:${OrganizationId}`.

`OrganizationId` means the Anthropic organization ID, not your AWS Organizations ID. `UserProfileId` starts with `uprof_` and is set when the bucket is for one customer of a company that offers Claude to its own customers; the roles then accept only the calls Anthropic makes for that customer.